"The dashboard was not updated: [reason]." is the line a plant supervisor reads when the overnight run could not publish the site's Operations Command Center dashboard. The report still exists in that case, as a file at `pulse-output/operations-<site>-<day>.html`. Placing it directly in Claude's reply is reserved for the situation where writing a file is impossible too. This fallback is defined by the `morning-plant-pulse` skill of Anthropic's Claude for Manufacturing plugin.